After two rounds of a sample eval hill-climb on a Claude app, a when-to-search rule had lifted the test score from 0.62 to 0.70, and `effort=medium` had brought s/turn down from 19.8 to 11.2. The plan was to try both together and measure latency again. In `/claude-api hillclimb`, that verdict and plan appear beneath the status table as its final line: "Best so far: round 1 (test 0.70). Next: combine round-1 rule with `effort=medium` and re-check latency."